To find out which agent did what when several Claude Managed Agents specialists worked on one job, a developer can trace the work in the Claude Console. Those specialists, each given a piece of the job by a lead agent, run in parallel and share a filesystem. Parallel work, the shared filesystem and Console tracing are all part of multiagent orchestration, which reached public beta on May 6, 2026.